**Our tickets arrive mostly in one language, plus several others. If Claude routes them all, how much accuracy loss outside the main language is acceptable?**

Target a drop of no more than 5–10 percent in accuracy for non-primary languages. This success criterion, multilingual handling, assesses whether Claude routes support tickets accurately in multiple languages. Measure routing accuracy, meaning the share of tickets sent to the right team or person on the first try, across the different languages you receive, and see how far the non-primary ones fall. Claude can classify tickets in various languages without separate models or extensive translation processes, and this measurement tells you how well that works on your queue.